**Q: How do I pull just a few fields out of an `ant` list result without piping to jq?**

Use the `--transform` flag of `ant`, Anthropic's command-line tool for the Claude API. It takes a GJSON path, a compact syntax for selecting values from JSON. On list endpoints the path is evaluated against each item, so you write it as if you were looking at one record:

```sh
ant beta:agents list --transform '{id,name,model}' --format jsonl
```

That command lists agents, which are a beta resource, and keeps only `id`, `name` and `model` from each one. There is one exception to the per-item rule. With `--format raw`, the path runs on the whole page, meaning the response envelope that wraps the items, so a path written for a single item no longer lines up.